# Ticket reply: "I finished the course, but the report doesn't show me"

Hi Mateo,

Our training report is built from `GET /v1/organizations/academy/enrollments`, the Admin API call that lists Claude Academy enrollments. An enrollment is one member's standing in one course, and nobody has more than one per course. The call returns only enrollments that belong to current members and that count toward our organization. You are a current member, so the open question is where your enrollment counts.

That was settled by whichever of two events happened first:

- **You enrolled on Claude Academy.** The enrollment then counts toward the organization or personal account you were signed in to at that moment.
- **You brought the course over from Skilljar, the former course site.** It then counts toward the organization or personal account you were signed in to the first time you brought courses over. When any of those courses counts toward our organization, courses that arrive from Skilljar afterward can count toward it as well.

You said you signed up on Claude Academy from your personal account, which explains the gap. You can move the enrollment from that account to our organization, and from then on it counts toward us. Please don't delete your Claude Academy data or your Claude account to start fresh, because either action deletes the enrollment.

Once it is listed, the report marks you as finished if `status.type` is `completed`. That status is final. Any status our code doesn't recognize is counted as not completed, since Anthropic can add new ones. The date column comes from `status.completed_at`, a field that exists only on a `completed` status, and it can be `null` when the date isn't known. A blank date beside your name would therefore still be a completion.